A resource modified concurrently can produce a 409 from the Claude API, caught as `ConflictError` in the Python and TypeScript SDKs or `AnthropicConflictException` in C#. In the same order of languages, a badly formed request (400) is `BadRequestError` or `AnthropicBadRequestException`, a missing resource (404) is `NotFoundError` or `AnthropicNotFoundException`, and an oversized request (413) is `ContentTooLargeError` or `AnthropicContentTooLargeException`. Status 429 maps to `RateLimitError` or `AnthropicRateLimitException`, 504 to `GatewayTimeoutError` or `AnthropicGatewayTimeoutException`, and 529 to `OverloadedError` or `AnthropicOverloadedException`.